AI Fluency for Creative Work, a course on Claude Academy, gives learners two lenses for analyzing a creative practice: the Value Lens and the Production Lens. The Production Lens covers Production Constraints (Time, Effort and Resources) and Technological Complexity, which is how technology acts on them. By the end of the Production Lens lesson, learners have both lenses, and the next lesson introduces the 4D Framework.